After years in antibody engineering, a scientist moves to a team that builds tiny designed proteins. He expects to run his familiar red-flag checklists on the new candidates and get a clean yes or no on whether each can be developed.

The honest-limits language of binder-gauntlet, Anthropic's skill for de novo miniprotein binders in the `life-sciences` repository, says this does not work. It states that "There is no validated computational developability gauntlet for de novo miniproteins" and that antibody flag sets, namely TAP and clinical-stage assay panels, "are calibrated on IgGs and do not transfer."

Because those flag sets were tuned on IgG antibodies, they do not carry over to miniproteins. The binder-gauntlet dossier handles developability differently: "Values are shown against reference proteins for orientation, not as pass/fail." He can see where a design sits relative to reference proteins, but the values give no verdict.